`ANTHROPIC_API_KEY` takes priority over an `org:admin` token. As long as the variable is set, the Anthropic SDK and the `ant` CLI authenticate with the key, so clear it before interactive admin work on the Claude Admin API.

```bash
unset ANTHROPIC_API_KEY
```

Once the key is gone and you have signed in and exported `ANTHROPIC_AUTH_TOKEN`, the SDK and the CLI in that shell attach the exported token to every call. Which `ant` profile is active makes no difference there.